Telling Anthropic that the current organization is free of protected health information (PHI) is off limits for one group of companies setting up Enterprise Frontier Safeguards (EFS) on Claude Platform. They must not say so in the Verification Portal, and they must not say so through their account team. They should create a new organization and use EFS there. The group consists of companies that hold both a Business Associate Agreement (BAA) with Anthropic and Legacy Zero Data Retention (ZDR).